**Q: I'm the Primary Owner of our Claude Team workspace. I turned on member exports and my colleagues now see "Export data", but I don't. Bug?**

That's expected behavior. Primary Owners of a Claude Team or Enterprise organization aren't shown the "Export data" button in their personal settings. Your role uses a different route with a wider scope: go to Organization settings > Data and privacy, where a Primary Owner exports the data for the whole organization. The personal button under Settings > Privacy is what your members use for their own chats once "Allow members to export their own data" is on.